**Q: What happens on the session side when the analyst in the assistant-ui quickstart tries to run a shell command?**

The command doesn't run yet. The agent definition in Anthropic's assistant-ui quickstart, `agents/spreadsheet-analyst.md`, sets the `bash` tool to `permission_policy: always_ask`. With that policy, the Claude Managed Agents session emits the `agent.tool_use` event for the command and then parks, meaning it stops and waits for an answer. The pause shows up as this event:

```
session.status_idle { stop_reason: { type: "requires_action", event_ids: ["sevt_..."] } }
```

The app responds to that `requires_action` stop reason by showing an Allow/Deny gate on the bash card.